A minimal eval is the cheapest setup that can clear a Claude API tradeoff lever such as effort, budgets or model choice. Its inputs are about 20-30 real requests, taken from production logs or written by the user, then frozen so that every configuration runs the identical set. Its runner is a script that sends those inputs through one configuration, records each output along with `response.usage`, and reports pass rate and cost per task. A sweep loops that script over configurations. The cost estimate is inputs × configs × baseline cost per task.